Anthropic's Prompt Engineering Interactive Tutorial was written to use Claude 3 Haiku, which its README called Anthropic's "smallest, fastest, and cheapest model." The README also named two other models, Claude 3 Sonnet and Claude 3 Opus, and described both as more intelligent than Haiku, with Opus the most intelligent. Those descriptions are dated: a notice on the repository says that the models the tutorial was written for have been retired.